Four choices define a key that suits Claude Platform on AWS: it is Symmetric, it is used to Encrypt and decrypt, its material comes from KMS, and it is a Single-Region key. In the AWS KMS Create key wizard these map to **Key type**, **Key usage**, **Key material origin** and **Regionality**, with the last two found under Advanced options. All of them appear in the Configure key step, which you complete when creating a key for CMEK (customer-managed encryption keys).